An engineer at an online tutoring company wants a quiz tool that students open inside their video lesson. She has installed the partner-built Zoom plugin for Claude from Anthropic's knowledge-work-plugins GitHub repository and is looking for the part that covers this kind of build.

That part is the zoom-apps-sdk skill, a reference skill for web apps that run inside Zoom meetings, webinars, the main Zoom client, or Zoom Phone. Its front matter marks it `user-invocable: false`, and it describes itself as background reference to use after routing to an in-client app workflow. The skill says to prefer the `choose-zoom-approach` skill first. From there, the route leads to zoom-apps-sdk for four topics: the Layers API, Collaborate Mode, in-client OAuth, and runtime constraints. Her quiz runs inside a meeting, so it falls within the skill's scope.